Kwame teaches an evening course on AI tools and is building a timeline of Anthropic's 2024 launches. His notes mention a new model and a new feature arriving in early summer, and he has left two blank rows because he assumes they came out on different days.

One row is enough. Claude 3.5 Sonnet, the model, and Artifacts, the feature, both became available on June 20, 2024. Kwame can enter that single date and list the two releases under it. The entry follows May 10, 2024, when Anthropic introduced the Prompt Generator tool for creating prompts tailored to specific tasks. The shared June date is recorded among the evaluation questions of the Claude Cookbook guide "Retrieval augmented generation", published July 2, 2024, whose recorded run also used Claude 3.5 Sonnet as the judge of generated answers.